A university department administrator loses part of each Friday recording what already happened and asks how much of that time automation could realistically return. Betty Woods of Miro offered her own comparison to Anthropic. Updating her project-tracking Miro table line by line used to take over 90 minutes on Friday mornings, time she described as "acting as a historian." With Claude Cowork, she said, the documentation takes about 10 minutes. Woods, Scaled Success Lead for Global Programs, uses the saved time to draft briefs for the next phase of a project, identify key wins, and proactively solve blockers. In her words, "Cowork took over the busywork of documenting the past so I can focus entirely on strategizing for the future."